A meeting bot built on Zoom's Meeting SDK for Linux can break when a new SDK version arrives, so the upgrade needs checking in order. The recommended sequence opens with the release notes, read for breaking changes, and moves to the header files, which show the real method signatures. A test compile with the flag `-Werror=deprecated` follows. If the release added new token types, authentication gets updated, and the last check confirms that raw data still flows. This routine appears under "When SDK Updates" in the Linux scenarios guide of the Zoom plugin in anthropics/knowledge-work-plugins.